**Q: I'm new to this. My team talks through decisions with Claude and then nobody writes them down. Can the Notion Memory plugin turn a chat into a proper Notion page?**

That job belongs to notion-knowledge-capture, one of the skills included in the Notion Memory plugin on the Claude marketplace. According to the plugin's listing, the skill transforms conversations and discussions into structured documentation pages in Notion. It works from the chat context, capturing the insights, decisions and knowledge found there, then formats that material appropriately and saves it to places such as wikis. For a team like yours, a discussion that ended in a decision is the input, and a structured Notion page is the output.